Some retrieval-augmented generation (RAG) systems already cut their text to exactly the size they want cited, and further splitting would be unwelcome. Others retrieve long passages and want Claude's references to narrow down to individual sentences. The Claude API's citations feature serves both. For sentence-level references, wrap every retrieved chunk in a plain text document. To prevent extra splitting, or to define the extra splits on your own terms, use custom content document(s).